An operations script might need to report on a team's Claude Code productivity, look up a Claude Console organization's rate limits, set a limit on a workspace and read the IP allowlist. Productivity figures come from the Claude Code Analytics API, both limit tasks belong to the Rate Limits API, and the allowlist is read through beta endpoints. All of these are reachable with a single Console Admin API key.